# Who works on MCP tool result shape

Questions about the shape, stability, and audience of tool results in the Model Context Protocol (MCP) sit within the roadmap area called Improved Primitives. Two leads, Kurtis Van Gent and David Soria Parra, head the working group assigned to them, which is found on Discord at `#core-primitives-wg`. Its name is the Core Primitives working group.